A volunteer who handles publicity for a community theater is used to doing all the checking herself. She receives a poster draft, compares it with her list of requirements, sends corrections and waits for the next round.

When Claude designs the poster, part of that loop can be written into the prompt. After stating her standards (match the uploaded branding guidelines, no overlapping elements, nothing running off the page), she tells Claude to assess its own output and keep improving it. The example prompt in Claude Academy's "Create brand assets" use case ends this way:

```
Evaluate and grade your work to make sure all these standards are met. If there is room for improvement in your designs, iterate until you've reached success.
```

The instruction refers back to the standards, so she lists them clearly earlier in the same prompt.